Auditing her deploy logs, a developer at a car-rental company sees that her last API call choosing a version of the fleet-report plugin predates November 8, 2026. She had assumed that edits administrators save in claude.ai could never reach staff without her approval.

That assumption is unsafe. Choosing a version through the Claude Enterprise Plugins API pins an organization-owned plugin, but a pin set through the API before November 8, 2026, should be treated as set in claude.ai. Under such a pin, an administrator's saved version might become the served one without anyone choosing it, when the newest version before the save was served or was waiting for its content scan.

To replace the pin, she sends `POST /v1/organizations/plugins/{plugin_id}` with an Enterprise Admin API key (`write:plugins` is accepted), setting `served_version_id` to the version she wants. Versions saved in claude.ai afterward are stored until chosen.